Claude Desktop on 3P constructs its Microsoft Foundry endpoint URL from the name of the Foundry resource that an administrator created in Azure. Even when requests go through a gateway or proxy configured with `inferenceFoundryBaseUrl`, the app still needs a resource name, and it should be the name of the resource that sits behind the gateway. The name is entered in the **Azure AI Foundry resource name** field, which corresponds to the string key `inferenceFoundryResource` (version 1.2581.0 and later).